**What `a key is written twice` points to**

`a key is written twice` tells the operator of a self-hosted Claude Managed Agents server that the settings file contains two sections under the same name. The message appears in the server log. Find the repeated name, merge the contents of both sections into a single one, and restart the server. For instance, a file with two `risk_detection` sections needs them combined into one `risk_detection` section.